**Can a 3P update cover a whole company, or only small teams?**

Either works. In Anthropic's anthropics/skills repository, the internal-comms skill's guide to 3P updates (Progress, Plans, Problems) says the format fits a team of any size, all the way up to the entire company. What changes is the level of detail: the larger the group, the less granular its items should be. The guide illustrates this with two cases. A mobile team might report "shipped feature" or "fixed bugs," while the company as a whole would carry weightier items such as "hired 20 new people" or "closed 10 new deals."